When should a request to Claude Fable 5.2 or Claude Mythos 5.2 omit `strict` and leave tool input checking to application code? That is the approach wherever these two models have no structured outputs, the feature family made up of JSON outputs and strict tool use. Falling back from one member of the family to the other doesn't help, since both are unavailable. The organizations affected are those that use customer-managed encryption keys.